**Calling Redact a Memory Version with curl**

Redact a Memory Version, a beta endpoint of the Claude API on Amazon Bedrock, can be called from curl as a POST with no request body. The memory store ID and the ID of the version (one entry in a memory's history) go in the URL, and AWS SigV4 signs the request.

```bash
curl https://bedrock.$AWS_REGION.amazonaws.com/anthropic/v1/memory_stores/$MEMORY_STORE_ID/memory_versions/$MEMORY_VERSION_ID/redact \
    -X POST \
    -H 'anthropic-version: 2026-10-21' \
    -H 'anthropic-beta: managed-agents-2026-04-01' \
    --aws-sigv4 "aws:amz:$AWS_REGION:bedrock" \
    --user "$AWS_ACCESS_KEY_ID:$AWS_SECRET_ACCESS_KEY" \
    -H "x-amz-security-token: $AWS_SESSION_TOKEN"
```